Should a proxy change be rolled back over one bad result? A developer at a moving company faces that choice while checking the MCP tunnel in Claude Enterprise that feeds a quoting assistant. The tunnel client's `doctor` command, which shows how the client connects to Anthropic, printed an `auth` line starting with `FAIL`.

The first step is to run the same command again, because a deployment at Anthropic can cause a brief failure. On Docker Compose, from the deployment directory:

```bash
docker compose exec tunnel-client /tunnel-client doctor --config /etc/tunnel-client/config.yaml
```

If `FAIL` comes back, check the HTTP forward proxy's address and its required settings, and look up the message among the tunnel client errors. Fix the cause and rerun. The check passes only when both `relay.anthropic.com` hostnames have an `auth` line starting with `OK` and a `path` line naming the proxy.